Per-user cost controls, audit logs, server-managed settings and an analytics dashboard are the administrative tools that an enterprise can use while running Claude Code with zero data retention. A company does not have to give up these four capabilities in order to keep its prompts and responses from being stored. The offering that combines them is Zero Data Retention (ZDR) on Claude for Enterprise, which Anthropic enables separately for qualified accounts.